**Our support queue is mostly the same dozen questions worded slightly differently, and my team is worn out by them. Is that a sensible thing to hand to Claude, or is it too trivial to bother?**

It's one of the key signs that automation makes sense. Anthropic's customer support guidance for Claude Platform lists a high volume of repetitive queries as an indicator for using a large language model (LLM) such as Claude on portions of your support process. The reasoning is that Claude is efficient at working through large numbers of similar questions. The benefit lands on your staff as well: with the repeated questions handled, human agents have time for the more complex issues.